A developer who looks for `thinking.display` while configuring an agent in Managed Agents won't find it. Agents there lack a `thinking` field altogether, so the setting that shows Claude's notes between tool calls isn't available, and session events are the way to follow the work. Those notes are progress updates. Their display setting works only on the Messages API, where it's in beta for select models and needs `thinking-display-updates-2026-08-18` on every request.